Opus batch rates on the Message Batches API, which handles Claude Messages requests asynchronously, split at version 5.5. Claude Opus 5.6 and Claude Opus 5.5 are priced at $2 per million input tokens and $10 per million output tokens. Five earlier versions, Claude Opus 5, Opus 4.8, Opus 4.7, Opus 4.6 and Opus 4.5, share a higher price of $2.50 per million input tokens and $12.50 per million output tokens. Price lists abbreviate a million tokens as MTok.